`claude-mcp-gateways` is the IndexedDB database in which Claude for M365 keeps client registrations, access tokens, and refresh tokens for connectors the user has authorized. Entries are scoped to the connector's address, not to the individual user. One exception applies: an entry made while signed in to an organization that manages the add-in from the Enterprise Admin Console also holds the IDs of that organization and of the user's account. The add-in uses such an entry only while that account is signed in to that organization.